**Which Claude API endpoint reports an organization's usage?**

A developer who wants to see an organization's usage has a current route and a legacy route. New code should use the Usage and Cost Analytics API through `GET /v1/organizations/analytics/usage`. An existing integration may instead send `GET` requests to `https://api.anthropic.com/v1/organizations/usage_report/messages` and receive Messages API usage grouped into time intervals. That address is the Get Messages Usage Report endpoint of the legacy Usage and Cost API, and it is not the recommended choice for new work.